`BaseX`, not `XBase`, is the naming pattern for base classes in anthropics/anthropic-sdk-python, as in `BaseClient` and `BaseAPIResponse`. The repository's CLAUDE.md sets three more class conventions. An abstract member is declared with `@abstractmethod`, not with a body that raises `NotImplementedError`. Public classes declare attribute types above `__init__`, while an internal class can just assign them in `__init__`. Constructors of internal helpers with several arguments are keyword-only, so arguments can't be swapped by position.